On Docker Compose, a Claude Enterprise MCP tunnel takes a replacement connect token as a file in the install's deployment directory. You enter the token at a silent shell prompt, and `install` writes it from stdin with mode `0400` and with owner and group `65532`.

```bash
(
  sudo -v && printf 'Connect token: ' && read -rs TOKEN; echo
  [ -n "$TOKEN" ] && printf %s "$TOKEN" |
    sudo install -m 0400 -o 65532 -g 65532 /dev/stdin data/connect-token &&
    sudo ls -l data/connect-token
)
```

A nonzero size and a current timestamp in the `ls -l` line are what you look for on the written file, `data/connect-token`.